Every Friday a business analyst is asked for a weekly meeting report from the company's Zoom account, and he would like a script to fetch the data. The guide "Backend Automation with Server-to-Server OAuth" in the Zoom plugin for Claude includes a function for weekly meeting reports. It obtains an access token from `getZoomToken()`, the guide's Redis-cached token helper, and sends a GET request to the users report endpoint. The `from` and `to` parameters mark the start and end of the week:

```javascript
async function generateWeeklyReport() {
  const token = await getZoomToken();
  const response = await axios.get(
    'https://api.zoom.us/v2/report/users',
    {
      params: {
        from: startOfWeek(),
        to: endOfWeek()
      },
      headers: { Authorization: `Bearer ${token}` }
    }
  );
  return response.data.users;
}
```

The function returns the `users` field of the response data. The plugin's `zoom-rest-api` skill covers the reporting endpoints.